Users of a wedding-planning chat return to a single thread for months. The developer has no specific material in mind to delete and simply needs the conversation to stay manageable. Which Claude Platform mechanism should he try first?

Server-side compaction. For most use cases it is the primary strategy for managing context in long-running conversations. It is also generally preferred over client-side compaction, the SDK-based alternative that generates a summary and replaces the full history.

Context editing is aimed at narrower scenarios, where a developer needs finer control over exactly what gets cleared. If the planner later gained a vendor-search tool whose old results cluttered the thread, he could clear those with `clear_tool_uses_20250919`, or manage earlier thinking blocks with `clear_thinking_20251015`. Both strategies are in beta and require the header `context-management-2025-06-27`.